A product designer is chatting with Claude at work when she spots a message saying her login has lapsed. She worries that her account was disabled and starts writing a help desk ticket.

The message is routine when an employer manages Claude Desktop 3P through Anthropic's Enterprise Admin Console. The Claude sign-in expires about once a month. When it does, Claude Desktop 2.42304.0 or later shows **Your sign-in has expired** or **Your session has expired**, along with a **Sign in again** button.

She can click **Sign in again** and use her work account. Her running app keeps its current settings and her conversations continue in the meantime, but until she signs in, it doesn't download her organization's configuration changes or report usage analytics.